**Q: Which license for MCP code contributions? Any exceptions?**

Apache License, Version 2.0. The Model Context Protocol project calls it the "Project License", and its text is at https://www.apache.org/licenses/LICENSE-2.0. It works in both directions: code and specification contributions coming into the project must be made under it, and the code and specifications the project releases are made available under it too.

There is one exception. The Core Maintainers, the group that drives MCP's overall direction, may approve an alternative open license, or several, for inbound or outbound contributions. They do so on an exception basis, so plan on Apache 2.0 unless such an approval exists. Documentation other than specifications is handled separately, under Creative Commons Attribution 4.0 International.